**How Zoom Events granular scopes are named**

The partner-built Zoom plugin in Anthropic's knowledge-work-plugins GitHub repository is a Claude plugin for planning, building and debugging Zoom integrations. Its OAuth skill includes a granular scopes reference, `granular-scopes.md`, which pairs each Zoom API endpoint with the OAuth scopes listed for it.

For the Zoom Events groups Files, Hubs, Registrants, Reports, Sessions, Speakers and Ticket Types, every endpoint has two scopes. The base scope has the form `zoom_events:<action>:<resource>`, and the second is the same string with an `:admin` suffix. Getting session information, for instance, is listed under `zoom_events:read:session` and `zoom_events:read:session:admin`.

Sessions show the pattern clearly. Listing them uses `zoom_events:read:list_sessions`, getting one uses `zoom_events:read:session`, creating one uses `zoom_events:write:session`, updating uses `zoom_events:update:session`, and deleting uses `zoom_events:delete:session`. Creation takes the `write` action, and the list operation is a `read` scope whose resource begins with `list_` and is plural.

Speakers follow the same five-part shape: `zoom_events:read:list_speakers` to list, `zoom_events:read:speaker` to get, `zoom_events:write:speaker` to create, `zoom_events:update:speaker` to update and `zoom_events:delete:speaker` to delete.

Ticket types have four scopes of this kind. `zoom_events:read:list_ticket_types` lists them, `zoom_events:write:ticket_type` creates an event ticket type, `zoom_events:update:ticket_type` updates one, and `zoom_events:delete:ticket_type` deletes one. Each session, speaker and ticket type scope named here also has its `:admin` form, such as `zoom_events:delete:speaker:admin` or `zoom_events:write:ticket_type:admin`.